Staying in one Claude conversation while working on IT tickets is a use that the Claude marketplace describes for one of its plugins. A user can browse existing tickets, incidents and service requests, create new ones and update them, with no need to step out of the chat. That description comes from the marketplace listing for the Freshservice plugin, and the records in question live in Freshservice.